**Worked Example: A Field Service App With Agents and an Operator**

Suppose a company wants one React Native app for two groups. Field agents join support calls, and an operator starts scheduled sessions from a phone. The React Native Meeting SDK reference in the Zoom plugin (a partner-built Claude plugin in Anthropic's knowledge-work-plugins GitHub repository) has a scenario for each role.

**The agents.** Their role corresponds to the support/field workforce app. Joining support calls is the core activity, and share and chat controls are optional. The team decides that its agents should have both.

**The two platforms.** Some agents carry Android devices and others carry iOS devices. The plugin's workforce scenario warns that Android/iOS parity is not guaranteed, so the team does not assume that one configuration behaves the same way on both. It takes the two measures that the scenario lists:

1. Settings are tuned independently for each platform.
2. Runtime fallback handling is added for feature flags that turn out to be unsupported.

**The operator.** This role follows the mobile host operations scenario, which has three parts. The operator is authenticated and starts scheduled sessions from mobile. The backend calls Zoom APIs to retrieve the host ZAK, a credential tied to the host. The app then uses `startMeeting` with `zoomAccessToken`.

The resulting plan has a backend task (fetching the host ZAK), an operator path built on `startMeeting`, an agent path for joining calls with share and chat, and separate Android and iOS settings backed by fallbacks at runtime.